**Session idle timeout** is one of the session limits on the Config page of Claude for Government. When an administrator shortens it, new sign-ins get the shorter value immediately. Members who are already signed in do not switch at once; they move to the new value within the timeout period that their session already had.